ZDR, short for zero data retention, is a data handling category for which Claude's prompt caching is eligible. The eligibility has a qualifier: restrictions apply to Covered Models. It also has a scope, since the applicable endpoint is `/v1/messages`. Prompt caching is the feature that lets the API resume from a prompt prefix, and both its automatic and explicit forms are ZDR eligible.